**Filling in a "visible or not" table**

An auction house connects its lot catalog to Claude Enterprise, and a network engineer asks for a simple table: which items can the company's decrypting gateway see?

For an MCP tunnel behind a forward proxy that intercepts TLS, the answer depends on whether the tunnel client is exempted from inspection or all connections are inspected.

| Item | Tunnel client exempt | All connections inspected |
| --- | --- | --- |
| Any setup token | Readable | Readable |
| Connect token | Hidden | Readable |
| MCP requests and responses | Not readable | Not readable |

Inspecting all connections also exposes the tunnel hostnames to the proxy. The last row holds because MCP traffic rides inside the inspected connection in a second TLS session, whose ends are Anthropic and `mcp-proxy`, the tunnel stack's own proxy. Catalog lookups and their results stay unreadable to the gateway under either choice.